**Does every `requires_action` pause wait on my code?**

*From the name, I took it that whenever a self-hosted Claude Managed Agents session goes idle with `stop_reason.type` set to `requires_action`, my program must respond.*

Not every time. The value means that the session paused for a tool call, and the kind of call decides what ends the pause.

For a custom tool call, or a request to confirm a tool call, you're right: only your code can answer.

A tool that a worker runs, such as `bash`, is different. Such calls normally don't pause the session at all. A pause happens only if no worker takes the call for about 3 minutes, and it lasts until a worker returns the result. Your code has nothing to answer in that case. Keep the event stream open, and the turn resumes when a worker runs the call.